**Q: My understanding is that connecting Lattice to Claude relies on the permissions we already have, not on some different set. Is that right?**

Yes, that matches what Lattice says. Its plugin listing on the Claude marketplace describes Lattice MCP, the connection that carries performance-management context into Claude, this way: "It brings Lattice data into the flow of work, grounded in the same permissions customers already trust." The sentence makes two claims. One is that Lattice data reaches people where they are already working. The other is that this rests on the permissions that customers have today. Both are Lattice's statements, and the listing gives no further detail on how those permissions are applied.